Dropping a pre-built template into an email, keeping signatures dynamic, adding a Zoom meeting link automatically, pulling contact info from a CRM into a message and translating email content are five jobs that an app inside the Zoom Mail tab can take on. The file `zmail-sdk.md`, part of the Zoom plugin for Claude in Anthropic's knowledge-work-plugins repository, gives these as use cases for Zoom Mail plugins built with the Zoom Apps SDK.